School cafeterias email next month's lunch menus as attachments, and a parents' calendar app turns them into daily entries. The developer's Python mail handler holds each attachment as raw bytes. There is no web address to point at.

A base64 source fits a PDF without a URL. Base64 encoding turns the bytes into a text string that travels in the Claude Messages API request. The `document` block's `source` holds three fields: `type` set to `"base64"`, `media_type` set to `"application/pdf"`, and `data` carrying the string.

```python
import base64
import anthropic

pdf_data = base64.standard_b64encode(raw_bytes).decode("utf-8")

client = anthropic.Anthropic()
message = client.messages.create(
    model="claude-opus-5-6",
    max_tokens=1024,
    messages=[{
        "role": "user",
        "content": [
            {"type": "document", "source": {"type": "base64", "media_type": "application/pdf", "data": pdf_data}},
            {"type": "text", "text": "List the lunch for each school day."},
        ],
    }],
)
```

The attachment must be a standard PDF without passwords or encryption.